The cold-start interview in Anthropic's privacy-legal plugin also covers companies acting as controller, which send data processing agreements (DPAs) to their vendors. It puts to them the same DPA questions it asks processors, on topics such as audit rights, breach notification and subprocessor approval, but with opposite polarity: what does the company require from vendors? The interview further asks which single DPA term is an automatic reject.